**Sketching a thin vault wrapper for a Java codebase**

Teams that use Claude Managed Agents from several Java classes often want one small class for vault calls. A vault is the container for MCP server credentials, and its operations sit under the beta `client.beta().vaults()`. These notes cover what such a class needs to hide from its callers.

*Imports come from two SDK packages.* `VaultCreateParams` is in `com.anthropic.models.beta.vaults`. `CredentialCreateParams`, `CredentialUpdateParams` and the `BetaManagedAgentsMcpOAuth*` classes are one level deeper, in `com.anthropic.models.beta.vaults.credentials`. Expiry timestamps use the JDK's `java.time.OffsetDateTime`.

*Opening a vault* takes a name and metadata. Callers can hand over plain strings, and the wrapper converts each metadata value with `com.anthropic.core.JsonValue` and passes it to the nested `Metadata` builder:

```java
var vault = client.beta().vaults().create(VaultCreateParams.builder()
    .displayName("Alice")
    .metadata(VaultCreateParams.Metadata.builder()
        .putAdditionalProperty("external_user_id", JsonValue.from("usr_abc123"))
        .build())
    .build());
System.out.println(vault.id()); // "vlt_01ABC..."
```

The returned `id()`, a value shaped like `vlt_01ABC...`, is what the wrapper gives back.

*Credential calls place that ID differently*, which is the best reason to have a wrapper. `credentials().create` takes the vault ID as its first positional argument. `credentials().update` puts the credential ID in that slot and reads the vault ID from `CredentialUpdateParams.builder().vaultId(...)`. A wrapper method for rotation can accept both IDs under clear parameter names and route each to the right place.

*Archiving* needs no params object. It is one call with the vault's ID:

```java
client.beta().vaults().archive(vault.id());
```